Screening a billion social media posts each month for roughly $3,610 USD is possible, by Anthropic's estimate, at rates of $0.10 per million input tokens and $0.50 per million output tokens. Most of that sum is input: $2,860 for 28,600 million tokens (MTok). The remaining $750 covers 1,500 MTok of output. Real bills might vary from this projection. The model behind these content moderation numbers is Claude Haiku 5.5.